**I'm writing a parser for Claude Tag API responses. What comes back after a successful channel removal?**

Remove Slack Channel, the endpoint that deletes a channel's data from Claude Tag, confirms the removal with a small JSON object:

```json
{
  "type": "slack_channel_deleted",
  "slack_channel_id": "slch_011CZkZmRt4vNq8sHbYw2KdX",
  "id": "slch_011CZkZmRt4vNq8sHbYw2KdX"
}
```

The `type` field is `slack_channel_deleted`, which identifies the object as a removal confirmation. The other two fields, `slack_channel_id` and `id`, carry the same value: the `slch_` ID of the channel you removed. Your parser can read the channel's ID from either one. The Claude Tag API is currently in beta, and only Claude Enterprise organizations have access to it.